**Where do the tool input fragments show up in a PHP Claude stream?**

*Chatty asker:* Hey folks! My debug console prints streamed text fine with the Anthropic PHP SDK, but it stays silent while Claude prepares a tool call. I'd love to watch those arguments build up. Which field holds them?

*Answer:* Tool input travels in its own delta type (a delta is one incremental piece of a content block), called `InputJSONDelta`, rather than in `TextDelta`. When an event's delta is an `InputJSONDelta`, print the fragment:

```php
echo $event->delta->partialJSON;
```

Mind the spelling: `JSON` is in capitals. Use the fragments for display only. To get the parsed input, feed the events to `MessageAccumulator` and validate the result before running the tool, since invalid JSON comes back empty. Streams from `->beta->messages` use `Beta`-prefixed classes in `Anthropic\Beta\Messages`.